Lena, a site reliability engineer, built a panel showing whether Claude Code had a conversation summary ready ahead of time when it condensed a session. Many rows have nothing in that column, and she suspects her pipeline is dropping data.

The blanks can be expected. Claude Code's auto-compaction can prepare a summary in the background before the context window fills. The `precompute_reuse` attribute of the OpenTelemetry event `claude_code.compaction` records whether a compaction reused that prepared summary, but it is set in only two cases:

- `trigger` is `"manual"`.
- `trigger` is `"auto"` and the compaction is an idle compaction in an interactive terminal session.

Any other automatic compaction arrives without the attribute. Lena should limit the panel to events where `precompute_reuse` is present and calculate her reuse rate from those, rather than counting an absent value as a miss.